**Client-host-server architecture in the Model Context Protocol**

The Model Context Protocol (MCP), as defined in specification version `2026-07-28`, follows a client-host-server architecture. The host is the application process, and a single host can run multiple client instances, which communicate with servers. MCP is built on JSON-RPC and concentrates on context exchange between clients and servers. This arrangement lets users integrate AI capabilities across applications while security boundaries stay clear and separate concerns stay isolated.